`CMA_SANDBOX_WORKSPACE_KEEP` can turn idle cleanup back on if the terminal holds a value for it, so unsetting it is the first of four steps that leave only the database running for a Docker Compose restore of self-hosted Claude Managed Agents:

1. Run `unset CMA_SANDBOX_WORKSPACE_KEEP`.
2. Run `docker compose down` in the Compose directory where the stack was last started. Following a failed redeploy, this is the old directory.
3. Change to the old Compose directory and remain there until the restore ends.
4. Run `docker compose up -d --wait postgres`.